### Validating header names before creating a Claude Tag `bearer` credential

*I'm writing a form where admins type header names for a Claude Tag Bundle credential. What should the form reject up front?*

Check two things. First, block the names that a `bearer` credential can't set: `Connection`, `Content-Length`, `Host`, `Keep-Alive`, `TE`, `Trailer`, `Transfer-Encoding`, `Upgrade`, and anything beginning with `Proxy-`. Second, block duplicates, since one credential can't repeat a header name. The Claude Tag API ignores case in names, so compare them case-insensitively: `X-Team-Key` and `x-team-key` are the same name and can't both appear. A `bearer` credential is the type that adds HTTP headers to Claude's request. The Claude Tag API is in beta and is offered to Claude Enterprise organizations only.